Board meetings and investor updates call for a polished slide deck, and Claude can generate one that spans several slides and contains charts and formatted text. The Claude Cookbook's financial applications notebook (October 15, 2025) demonstrates this with an executive presentation covering performance highlights, profitability trends and key takeaways, using `claude-sonnet-5-5` and a beta API request. The capability behind the deck is the PowerPoint Skill, `pptx`.